**The deployment mode restriction after leaving the admin console**

A key that restricts the deployment mode has to remain in the profile after a Claude Desktop fleet moves off the Enterprise Admin Console. For devices moved to standard Claude Desktop, `forceLoginOrgUUID` is the key to keep. On Claude Desktop 2.37337.0 or later, a device missing the key goes back to the admin console's configuration at its next launch, without asking the user. The exception is a user whose sign-in to your organization has expired or whom you removed; that user sees your organization's sign-in screen or a **Restart required** prompt.